**Q: There's no bubblewrap or `sandbox-exec` on Windows, so how does Anthropic Sandbox Runtime (srt) isolate a process there?**

It uses a separate account plus native Windows security primitives, and this support is alpha. The sandboxed process runs under a dedicated local user account named `srt-sandbox`, not as the calling user. Three mechanisms isolate it from that user:

- An egress fence built on the Windows Filtering Platform (WFP) restricts outbound connections and is keyed on the sandbox account's SID, its security identifier.
- A write-restricted token limits what the process can write.
- Explicit ACEs (access control entries) grant or deny the sandbox access to the filesystem paths you configure.

A one-time `windows-install` step provisions the account and installs the WFP filters.